A general counsel at a specialty coatings company learns that a departed chemist has joined a rival, and she wants to know whether the company did enough to keep its formulas confidential. The infringement-triage skill in the ip-legal plugin, part of Anthropic's claude-for-legal repository, covers this in trade secret mode under the heading of reasonable measures. It tells Claude to check five kinds of secrecy measures:

1. NDAs with employees, contractors and counterparties, including their scope and whether they were signed and enforced.
2. Access controls.
3. Marking.
4. Exit interviews and return of materials on termination.
5. Trade-secret policy and training.

She runs `/ip-legal:infringement-triage` with the facts. The measures form one of three flag groups in the trade secret output, and the result is a triage for attorney review, not a finding.